Change a single thing, run the project's eval, keep the change or roll it back, then move to the next one: this is how cost levers on the Claude API, such as effort or model choice, are worked through when an eval exists to measure output quality. Several changes are not bundled into one test. The loop depends on having the eval in place, and Anthropic's cost-optimization workflow calls it a hillclimb.